# Issue triage: the CLI and the Python service authenticate differently on one machine

**Report.** On a shared development host, the Anthropic CLI (`ant`) and our Python application use different credentials. The application drives Claude sessions through the Anthropic Python SDK, calling `sessions.create()` per task, then `events.stream()` and `events.send()` on each turn, which is the right home for that dynamic work. The host has Workload Identity Federation environment variables set and an active profile (stored login settings and tokens) on disk. No API key, auth token or named profile is present.

**What `ant` does.** It stops at the first credential that matches. After API keys and auth tokens comes a profile named by `--profile` or `ANTHROPIC_PROFILE`, then federation variables, then platform settings: Claude Models on Google Cloud (Anthropic managed), Claude Platform on AWS, Microsoft Foundry, Amazon Bedrock. The active or default profile on disk is consulted only when every one of those misses. Here federation matches, so the profile is never reached.

**What the application does.** It is pinned to a Python SDK release before 2.0. Those releases try the active profile before federation, so the profile wins.

**Scope.** The TypeScript SDK before 1.0 and the PHP SDK before 1.0 share the older ordering, and that TypeScript SDK also puts a `default` profile ahead of federation.

**Resolution.** Move the service to a current Python SDK, which follows the order `ant` uses and tries federation ahead of the active profile.

**Remaining difference.** Current SDKs leave out the CLI's platform steps. On a host with only Bedrock settings and an active profile, `ant` (2.15.0 or later) picks Bedrock while the SDK's order goes on to the profile.